A trade journalist on deadline needs to know how Bain's own leadership described its deal with Anthropic, and needs the speaker's name and title right.

The speaker is Philippe d'Arabian, Executive Vice President and Global Head of Partnerships at Bain & Company. In the August 25, 2026 announcement of the global partnership between Bain and Anthropic, he said: "Our partnership with Anthropic brings together its frontier AI technology with Bain's deep strategic and industry expertise to help clients turn the potential of AI into meaningful business results." His statement assigns each firm a role, with technology coming from Anthropic and strategic and industry expertise coming from Bain. The same announcement made Bain a Global Premier partner in the Claude Partner Network.